A score of 4,930/4,930 with zero inherited failures came from re-running the original C smoke suite of tinyexpr during its migration to Rust. All 11 of the 11 translated integration tests passed as well. One BUG(port) marker and 23 TODO(port) markers remained in the completed port, each accounted for. These are the results the Claude Code Migration Kit's run notes give for Run 2.